**How saved engineering time went to the sales team**

Quick iterations on Anthropic's buying agent came from early and frequent testing, and from engineers having extra hours to work alongside the sales team. Those hours were freed by building with Claude Code and Claude Managed Agents. Writing on September 30, 2026, Carl Johnson of Anthropic turned the experience into advice that he called increasingly valuable as agent coding speeds up development cycles: "Use SMEs in the development loop," where SMEs means subject matter experts.